**Partial and all-or-nothing updates to Claude Tag workspace settings**

A Slack workspace connected to an organization can store its own Claude Tag settings. In the Claude API (beta), those stored values are changed through Update Slack Workspace, reached at `POST /v1/organizations/claude_tag/slack_workspaces/{id}`. The changes travel in the body parameter `settings`, a `BetaClaudeTagSettingsUpdate`.

Two rules govern what such a request does. The first is that the update is partial, which gives each setting three possible treatments:

| In the request | Effect on the workspace |
|---|---|
| Sent with a value | The setting changes to that value |
| Left out | The setting is unchanged |
| Sent as null | The setting is cleared, and the workspace inherits it |

Omitting a setting and sending it as null are therefore different instructions. Omission preserves whatever the workspace stores, while null removes the stored value so that an inherited one applies.

The second rule is that a request succeeds or fails as a whole. Suppose a request carries two settings and the API refuses one of the values. Neither setting is stored, including the one whose value was acceptable.

A successful call returns a `BetaClaudeTagSlackWorkspace` object. This type describes a Slack workspace that the organization has connected, either directly or through its Slack Enterprise Grid. It holds the settings that the workspace stores or, with `include_inherited`, the settings that apply in it.